`anthropic.DiagnosticsParam` is the value assigned to `Diagnostics`, the Claude Go SDK request field for prompt cache diagnostics. It has to be sent on every turn of a conversation, and its `PreviousMessageID` differs by turn: an explicit null on the first, then the ID of the previous response.

```go
Diagnostics: anthropic.DiagnosticsParam{PreviousMessageID: param.Null[string]()},          // first turn
Diagnostics: anthropic.DiagnosticsParam{PreviousMessageID: anthropic.String(previous.ID)}, // later turns
```

An empty struct is no substitute on the first turn, because it sends nothing.